Pattern identifiers and match indicators produced by Anthropic's automated safety scans can still be read after a customer revokes its key. They are held under Anthropic-managed encryption, not under the customer-managed encryption key (CMEK), so revocation doesn't lock them. Such records are derived from the scans and aren't conversation content. Anthropic's name for this category is safety screening metadata.